# When to resend an Admin API request for customer-owned storage

Customer-owned storage lets a Claude Platform workspace use your own bucket under Enterprise Frontier Safeguards, which is in beta. Errors from the related Admin API workspace requests differ in whether sending the request again helps.

Some errors allow a plain resend. A response saying that part of the request's changes might have been saved is one: the same request can go out again, and nothing already saved is applied twice. Read the message first, because it may tell you to set `safeguards_storage` to `none` beforehand. C# and Go spell the field `SafeguardsStorage`, while Java and PHP use `safeguardsStorage`.

Other errors call for a repair before the resend. An attach that fails because a Google Cloud Storage bucket's default key changed is fixed by applying the setup again, using the same folder and values, with a plan that destroys nothing. The attach request follows. The other key has to remain enabled, since objects written under it are still encrypted with it. Likewise, an attach that omits `transcripts_storage` and gets `transcripts_storage_required` needs a bucket that can receive Transcripts and Safety Cases, or help from your Anthropic account team.

One error rules a resend out. A create request that returns `workspace_created_incomplete` has made its workspace, and repeating it makes another. The response's message says what to do, usually to update the workspace identified by `error.details.workspace_id`. Organizations with Legacy Zero Data Retention (ZDR) don't make that update. They archive the workspace and create a new one in its place.